**Q: I'm an analyst, not a data engineer. I assumed the Collibra plugin for Claude was meant only for engineering teams. Is that right?**

No. The Claude marketplace listing for Collibra says its MCP server, the component that links AI assistants to an enterprise data intelligence platform, is "Governance-aware and built for data stewards, analysts, and engineers alike." Analysts are one of the three audiences named, alongside data stewards and engineers. The described capabilities cover more than technical work as well: the listing includes natural-language search of data assets and business glossary terms, and tracing business terms back to their underlying physical data, next to technical lineage and data contracts.